A Claude API call that tries to delete an organization webhook endpoint can get a `404` that looks just as though the API were not there at all. One cause is a missing beta header. The Delete Organization Webhook Endpoint method is in beta and requires this line on each request, without exception:

```
anthropic-beta: webhooks-2026-10-07
```

Requests from an organization for which Anthropic has not yet enabled organization webhook endpoints receive the same status.